**Why the oldest buckets are missing from a report**

A nightly inventory job at a hotel-booking company makes one request for the organization's registered buckets and gets back 20 entries. The ones connected longest ago aren't among them.

The job is reading only the first page. In the Admin API on Claude Platform, `GET /v1/organizations/external_storage` lists all buckets registered as customer-owned storage for Enterprise Frontier Safeguards (EFS, in beta). Results come newest first, 20 per page, so older entries fall on later pages.

There are two fixes. Pass `?limit=` to get up to 1,000 per page, or take `next_page` from the response and send it back as `?page=`:

```
GET /v1/organizations/external_storage?limit=1000
GET /v1/organizations/external_storage?page=<next_page>
```

Each entry is an External Storage, meaning Anthropic's record of a bucket.